One page is the limit for the executive summary of an Excel data pack, and Claude confirms this before delivery. At the same point it confirms that no required tab is missing, that the tabs follow a logical sequence, and that every tab carries a clear header and title. These three checks make up the Structure group in the final delivery checklist of datapack-builder, a skill in Anthropic's investment-banking plugin from the financial-services repository on GitHub.